**Running Claude Code runners on Kubernetes: what the recipe sets and omits**

Three replicas, each allowed up to four sessions and given 90 seconds of termination grace, make up the Kubernetes recipe for running Claude Code cloud sessions on self-hosted runners (a Team and Enterprise public beta). CPU and memory `resources` are absent, leaving the operator to size them for the chosen capacity. Each container starts with `self-hosted-runner --environment-secret-file /etc/claude/environment-secret --capacity "4" --base-dir /workspace` and reads the Secret `claude-runner-environment-secret` from a read-only mount at `/etc/claude`. The Deployment is identified this way:

```yaml
metadata:
  name: claude-runner
  namespace: claude-runners
spec:
  replicas: 3
  template:
    spec:
      terminationGracePeriodSeconds: 90
```